**Design note: oversight of code at and after deployment in the AI-native SDLC**

*Scope.* This note explains how review, governance and monitoring are arranged in the Deploy and Maintain stages of the Claude-supported AI-native software development lifecycle (SDLC), as laid out in Claude Academy's AI-native SDLC playbook.

*Review.* A traditional SDLC has humans review every line of code. The AI-native Deploy stage passes code through layers of agentic review, meaning review performed by AI agents. Human review does not disappear: it is reserved for regulated and critical code.

*Governance.* Traditionally, governance occurs in review cycles, and it is often inconsistent. The AI-native design moves it to the moment of action, so that rules are enforced as the AI acts. Hooks are the mechanism, and they serve as approval gates.

*Monitoring.* Once software is live, the traditional approach relies on humans to watch production for bugs. In the AI-native Maintain stage, agents monitor live deployments. A breached control band, meaning a deployment that has moved outside its expected limits, is diagnosed and fed back into the lifecycle as a new intent.md, the human-readable and machine-actionable file that the Plan stage uses.

| Concern | Traditional | AI-native |
|---|---|---|
| Reviewing code | Humans, every line | Agentic layers, with humans for regulated and critical code |
| Applying governance | In review cycles | As the AI acts, through hooks |
| Watching production | Humans | Agents |

*Accountability.* None of these shifts transfers responsibility to an agent. Every decision that requires judgment still has a human accountable for it.